One free place is needed before a Claude Enterprise MCP tunnel can take a new certificate authority (CA), and a tunnel holds at most two. When **Certificates** shows two entries that aren't revoked, expired or not, ask these questions in order:

1. Is a replacement already underway, without setup having stopped at the limit? Carry on with it, using the old fingerprint from your records, and free nothing.
2. Does each CA serve a separate cluster or first host? Remove one install.
3. In any other situation, revoke an unused certificate.